The `type` value `bash_20250124` identifies an Anthropic-defined tool, so its declaration in the Python orchestration mode example for the Claude API (`claude-opus-5-6`) has two keys and omits both `description` and `input_schema`:

```python
BASH_TOOL = {"type": "bash_20250124", "name": "bash"}
```

Being defined by Anthropic does not mean Anthropic runs the commands here. The application executes them locally. No sandbox surrounds them, and each command has the permissions of the process that launched the example.